**Video helper and canvas compared: Zoom Video SDK for Windows**

Two objects in the Zoom Video SDK for Windows deal with video, and they do different jobs. This comparison follows the Windows API reference in the Zoom plugin for Claude, kept in Anthropic's knowledge-work-plugins repository.

`IZoomVideoSDKVideoHelper` governs your own camera. The reference states the limit directly: "Controls YOUR camera. Does NOT control remote users' video." `IZoomVideoSDKCanvas` is a rendering object that belongs to a participant. It has the SDK draw video straight into the application's window handle, or HWND, and the reference marks it "Recommended for most apps."

| Question | `IZoomVideoSDKVideoHelper` | `IZoomVideoSDKCanvas` |
|---|---|---|
| How is it obtained? | `getVideoHelper()` on `IZoomVideoSDK` | `GetVideoCanvas()` on an `IZoomVideoSDKUser` |
| What turns the camera on and off? | `startVideo()`, `stopVideo()` | No such method is listed |
| What starts output to a window? | `startVideoCanvasPreview(hwnd, aspect, resolution)` | `subscribeWithView(hwnd, aspect, resolution)` |
| What stops it? | `stopVideoCanvasPreview(hwnd)` | `unSubscribeWithView(hwnd)` |
| What can be adjusted? | `switchCamera(deviceId)`, `rotateMyVideo(rotation)` | `setAspectMode(aspect)`, `setResolution(resolution)` |

Camera devices are the helper's business. `getCameraList()` returns the available cameras as an `IVideoSDKVector<IZoomVideoSDKCameraDevice*>*`, and `getNumberOfCameras()` returns the count as a `uint32_t`.

Return types differ between the two. Every canvas method in the table returns `ZoomVideoSDKErrors`. On the helper, `startVideo()`, `stopVideo()` and both preview methods also return `ZoomVideoSDKErrors`, but `switchCamera(deviceId)` and `rotateMyVideo(rotation)` return a `bool`.